About one week is how long completed items stay listed in `TASKS.md` before old ones are cleared out. The period is approximate, written as "~1 week", and it applies to the entries under the `## Done` heading. It is one of the conventions in the task-management skill, which belongs to the productivity plugin in Anthropic's anthropics/knowledge-work-plugins repository on GitHub.